# Runbook: Closing Out a Claude Managed Agents Session

Use this procedure to review a finished Claude Managed Agents session (beta), keep its results, and retire it. The code is for the Python SDK, with `client = anthropic.Anthropic()`.

**Step 1. Find the session.** `client.beta.sessions.list()` lists sessions. Session IDs have the prefix `sesn_`.

**Step 2. Inspect it.** Retrieve the single session and read its `status` and `usage`.

```python
session = client.beta.sessions.retrieve(session_id="sesn_011CZxAbc123Def456")
print(session.status, session.usage)
```

**Step 3. Prepare a folder.** Name it after the session, beneath `session_files`.

```python
import os

out_dir = os.path.join("session_files", session.id)
os.makedirs(out_dir, exist_ok=True)
```

**Step 4. Save the outputs.** These are the files that the agent wrote to `/mnt/session/outputs/`. Pass each file's ID to `download`, then call `write_to_file` on the returned content.

```python
files = client.beta.files.list(
    scope_id=session.id,
    betas=["managed-agents-2026-04-01"],
)
for f in files.data:
    if not f.downloadable:
        continue
    file_content = client.beta.files.download(f.id)
    out_path = os.path.join(out_dir, f.id)
    file_content.write_to_file(out_path)
    print(f"Saved {f.filename} to {out_path}")
```

Do not substitute `f.filename` for `f.id` in `out_path`. The filename is untrusted input; the `print` line uses it only so that an operator can tell which saved file is which. The `downloadable` test skips mounted input files, which appear in the same list.

**Step 5. Retire the session.** Archiving and deleting are two different methods, and each takes the session's ID as `session_id`. Run the one you intend.

```python
# To archive
client.beta.sessions.archive(session_id="sesn_011CZxAbc123Def456")

# To delete
client.beta.sessions.delete(session_id="sesn_011CZxAbc123Def456")
```